An online bike shop uses an agent to write product descriptions. The developer first followed each run over a live connection, then added a handler for notifications that the platform delivers by webhook. He copied his check for `session.status_idle` into the new handler, and it never matches.

In Claude Managed Agents (beta), webhook event types are separate from the event types on the session stream, and some of the names differ. The idle event is one such case: the stream uses `session.status_idle`, while webhooks use `session.status_idled`, with a final "d."

The fix is to compare against `session.status_idled` in the webhook handler and keep `session.status_idle` in the code that reads the stream. He should also check his other copied names against the webhook event types before reusing them.